Needing an unreleased bug fix, a backend developer points one of her Claude Code plugin's dependencies at a GitHub repository. After the next release, users find that none of the plugin's packages were installed, including the ordinary ones.

Claude Code's automatic dependency install accepts registry packages only. Every dependency must be a registry package pinned in the lockfile to an exact version, and a plugin with a git, GitHub, folder, workspace or linked dependency gets no install at all. She can switch back to a registry version, or install the GitHub dependency from a hook into the plugin's persistent data directory, `${CLAUDE_PLUGIN_DATA}`.

She should check the lockfile's download links too. Each must use `https`, unless it points at the installing user's own default npm registry.